**I review tools before leaving them running on a Mac nobody is watching. What safeguards does the iMessage plugin for Claude Code describe?**

The plugin's listing in the Claude plugin marketplace states that "Security is a core design principle" and names several measures. File sending blocks config directory paths, so those paths can't be sent out as files. Pairing codes, which are used to approve a contact, expire after one hour. The measure most relevant to your case is static mode, which locks down access at boot and is intended for unattended operation. The listing also says that access control can be changed only by direct terminal invocation, never by an incoming message.